**Measuring how large a cached tool set is**

How many tokens does a set of tool definitions occupy in the Claude prompt cache? Send a Messages API request in which the final entry of `tools` is marked with `cache_control`, then send it again before the cache lifetime ends. The definitions are written the first time and read the second, so the figure shows up in a different usage field on each response: initially in `cache_creation_input_tokens`, afterwards in `cache_read_input_tokens`.